An older log line from a Helm pod that shows `2/2` is the only kind of `at capacity` message that needs no follow-up in a Claude Enterprise MCP tunnel's connection check. Any other occurrence in the `tunnel-client` log, on Helm or on Docker Compose, leads to the troubleshooting case named "The tunnel is at capacity". On Helm, then, compare the line's age and its pod's `READY` value before deciding what to do.